An archive digitization project cleans up scanned letters with Claude Opus 4.1 on Claude Models on Google Cloud (Google managed). Years of scripts point at one regional endpoint, chosen because it sat near the project's storage bucket. The developer changes the ID to `claude-opus-5-6` and keeps the endpoint as it was.

The ID is right, but the endpoint isn't. Regional endpoints of Claude Models on Google Cloud (Google managed) don't serve Claude Opus 5.6. The scripts need a global or a multi-region endpoint, so the endpoint setting has to change along with the model ID. This step applies to migrations from Claude Opus 4.6, Claude Opus 4.5 or Claude Opus 4.1, which puts the archive's scripts in scope. It concerns the Google managed offering; the Anthropic managed version is a separate platform entry that uses the same model ID.